**When a 404 returns immediately after a replay**

You resent the whole conversation in a fresh create request, yet the next continue request got another 404. On Claude API message threads (beta header `message-threads-2026-08-12`), this can mean the conversation can't be stored, as might happen with a very large one. The remedy is to drop the `thread` parameter and send the conversation as an ordinary request. Unless configured for this, the SDK thread helper keeps replaying turn after turn. To make it go unthreaded, create it with `unsupported_request_behavior` in Python, or `unsupportedRequestBehavior` in TypeScript, set to `continue_unthreaded`.